A scheduled job will run the full eval for a Claude-powered ski-resort concierge at 2 a.m., when nobody is watching. The developer wants some assurance that the job won't spend the whole round's budget while requests are failing or slow.

Eval hill-climbing, the loop of changing an app and re-scoring it on a fixed eval, uses a canary before any unattended or expensive pass. The job runs one case and compares its error and latency profile with the baseline's, the baseline being the app's starting version. If the profile is degraded, it holds the round rather than burning it. The canary is one of three gates before a full pass. The others are a one-case premise probe for config changes and a printout of the resolved scope. Each gate costs at most one case, while the pass costs all of them.